**Q: Claude Code, fullscreen mode. `/context` isn't listing the individual items. How do I get them back?**

A: Add the `all` argument:

```
/context all
```

In fullscreen mode, Claude Code's `/context` command collapses the per-item breakdown, and `/context all` expands it. The command reports what occupies the context window for the current session, grouped into categories such as MCP tools, custom subagents, memory files and skills. If you are in fullscreen mode and want to check whether one particular memory file or skill description is present, run the expanded form so that the per-item breakdown is visible.